**Q: Honestly, I get lost in dashboards. Can I just ask something like "who are our top spenders" and get an answer about our Claude Enterprise usage?**

You can, in Analytics chat. Type a plain-language question about your organization's usage and Claude replies with a chart and a short written summary. Follow-up questions let you refine, drill down or change direction without starting again. It suits a specific question, or quick back-and-forth while exploring trends.

Watch the time frame. Results cover the last 30 days unless your question names a different range, so state the period when you want something else. The underlying data refreshes daily.